**Q: What does Claude call to send a text via the iMessage plugin, and what does it take?**

The iMessage plugin for Claude Code gives the assistant a tool named `reply`, which sends to a chat. It takes `chat_id`, identifying the conversation, and `text`, the message to send. An optional `files` parameter attaches files, which must be given as absolute paths. The tool auto-chunks the text, splitting it into pieces on its own, and any files go out as separate messages after the text. The plugin's other tool, `chat_messages`, handles reading history.